Checkmarx, the application security platform with Claude-powered agents for security and engineering teams, is available through the Claude Marketplace. A customer that has an existing Anthropic commitment can apply it to the purchase. The listing invites prospective buyers to contact the team to find the right path for their organization.